Sofia leads customer support at a travel booking company. She would like to test her team's new data assistant, but she has no quiz to give it, and she wants the test to reflect what her people really ask each week.

Atlan's Analytics Agent plugin, listed in the Claude marketplace, includes a skill named eval-generation that writes this kind of test. It produces an eval set for the user's agent: 20 questions the team already asks, each with a known answer. The set can be kept locally or saved to Atlan Trident. The skill is used when someone asks to build evals, so Sofia can make that request in those words. Because every question comes with a known answer, the plugin's accuracy-check skill can then test the agent on the set and score it.